Where in the command line does the tracing flag go when debugging a Claude API call made with the `ant` CLI? The documented example puts it first, immediately after the program name and ahead of both the resource and the action. Listing agents, which are in beta and so use the `beta:agents` resource with the `list` action, is the case it shows:

```bash
ant --debug beta:agents list
```

With `--debug` in that position, the request and response are printed to stderr, API keys redacted.